Several teachers in a school district say they work in Claude daily, yet the weekly digest built by the district's developer shows almost nothing for them. Those teachers recently began using Chat and Cowork unified, which brings Cowork's features into claude.ai chat, and the digest reads only the older chat fields.

The Claude Enterprise Analytics API puts this usage in fields of its own. In user activity, and in skill, connector and plugin usage, it appears in the `chat_cowork_unified_metrics` object. In activity summaries, which give organization-level active user counts, it is counted in three fields:

- `chat_cowork_unified_daily_active_user_count`
- `chat_cowork_unified_weekly_active_user_count`
- `chat_cowork_unified_monthly_active_user_count`

The digest should read the object for each teacher's row and the weekly count for its headline. On deployments that do not offer Chat and Cowork unified, these fields are left out of the response, so the parser should tolerate their absence.